**I believe the Scalable Capital plugin has a tool for cancelling orders and some for organising holdings into groups. Do I have that right?**

You do. Among the Scalable Capital plugin's order-related tools are cancel_order, get_trade_request_status and list_order_venues. For portfolio groups, one of the things the plugin's listing says you can manage, the tools are create_portfolio_group, add_portfolio_group_holdings, get_portfolio_group and list_portfolio_groups. When it comes to placing new buy or sell orders through the plugin, each supported order comes with a complete preview, is confirmed in chat, and is approved in the Scalable App on your phone.